# Code review: a drawing test for a notes pane

The excerpt below comes from a TypeScript test for a Claude Code mod with a notes field keyed `new-note`. In it, `ui` is the handle returned by `$.ui.mount`, the call that draws the pane through the mod's `ui.render` hook. The author wants to confirm that the pane draws while a note is typed but not yet submitted.

```typescript
await ui.input({ key: 'new-note', text: 'buy milk' })
expect(await ui.drawn()).toBeDefined()
```

**Line 1 submits the note.** By default, `input` types into the `Input` with the given key and then presses Enter. Typing alone needs `kind: 'change'`. If the field is later given `rows`, a multi-line value with `\n` in `text` becomes possible too.

**The addressing and timing are fine.** Handle methods locate elements by the `key` the mod set, and this one does. No delay is needed between the lines either, since each method resolves once the mod's handler has finished.

**Line 2 is the wrong tool for the check.** `drawn()` returns the entire tree from the most recent draw, which helps when inspecting the output. To catch an element tree that isn't valid for the app named in the mount's `surface` field, use `find` on an element that the mod's hook adds.

**Optional cleanup.** `unmount()` removes the drawing when the test is done with it.

Suggested revision:

```typescript
await ui.input({ key: 'new-note', text: 'buy milk', kind: 'change' })
expect(await ui.find({ key: 'new-note' })).toBeDefined()
await ui.unmount()
```

**Before merging.** A passing test says nothing about how the app paints the tree. This pane has a new layout, so open it in a real Claude Code session and look at it as well.